# Worked example: a trip planner with typed output

A travel app wants a Swift value rather than free text from Claude. It uses Claude for Foundation Models, the beta Swift package that plugs Claude into Apple's `LanguageModelSession` on iOS 27, macOS 27, visionOS 27 and watchOS 27 (all in beta).

First, mark a type with `@Generable`. Each field can carry a `@Guide(description:)` annotation that describes it. Then pass the type as `generating:`:

```swift
@Generable
struct Trip {
  @Guide(description: "Destination city") var destination: String
  @Guide(description: "Length in days") var days: Int
}

let response = try await session.respond(to: "Plan a trip to Tokyo.", generating: Trip.self)
print(response.content.destination)
```

The call uses Claude's structured outputs, and `response.content` is a `Trip`, so its fields are read directly.

Whether this works depends on the model. Each `ClaudeModel` declares its capabilities, and structured output must be among them. All compiled-in constants, such as `.sonnet5`, include it. With a model that lacks it, the package does not quietly fall back to something weaker. It throws `LanguageModelError.unsupportedGenerationGuide`.

Suppose the planner also accepts a photo from the traveler. Image input is another capability: a model that has it declares the framework's vision capability. The app supplies the image through the framework's standard session API, and the package translates it into the Claude API's image format.

For a prose itinerary shown as it is written, the app can stream:

```swift
let stream = session.streamResponse(to: "Describe a first day in Tokyo.")
for try await partial in stream {
  print(partial.content)
}
```

Each `partial` contains everything generated up to that point, since the elements are snapshots rather than deltas.